**A Slack audit entry shows Claude joining with no inviter**

An admin reviewing Slack's audit log may find that Claude entered a channel with nobody recorded as the inviter, and no one in the workspace remembers adding it. Nothing in the Claude Tag setup is wrong in that case. Slack can't see a member clicking a button in a direct message with Claude, so that click is missing from the record, and the log names the Claude app as the actor. The reason is that Claude carries out these joins with a permission of its own, `channels:join`.